"Theme and Preference Persistence" is the last of the 12 test scenarios in Canopy's `BUILD_PLAN.md`, a file in the archived anthropics/riv2025-long-horizon-coding-agent-demo repository. In User Settings, the tester switches the theme from Light to Dark, and the UI must update immediately. Three settings must survive a page refresh: the theme, the default project, which should auto-load, and the collapsed sidebar. After the date format preference is changed, dates shown on issues must use the new format.